Running a business from inside a Claude conversation, on accrual-grade accounting data, is the aim stated by a plugin that claims to link more than 1,000 sources. Its listing on the Claude marketplace gives the figure as "1,000+" and names banks, payroll and inventory systems beside Shopify, Amazon, Stripe, Meta and Google. The plugin making this claim is Finaloop.